Ingrid manages Macs for a mobile app team and has set `disableSideloadFlags` in Claude Code's managed settings, the settings that an administrator controls. Her iOS developers now want Xcode to start Claude Code together with an MCP server, and she has been considering removing the restriction altogether to make that possible.

She doesn't have to remove it. Claude Code 2.1.359 (January 5, 2027) added the managed setting `allowedMcpConfigFlagServers`. It lets an app such as Xcode start Claude Code with an MCP server that the admin has listed, when `disableSideloadFlags` is set. Ingrid keeps `disableSideloadFlags` in place and lists the server that the team needs in `allowedMcpConfigFlagServers`. Because it is a managed setting, the list is hers to maintain, and the allowance covers admin-listed servers.